The Zoom plugin for Claude, in Anthropic's knowledge-work-plugins repository, has a reference titled "Web: Performance and CPU (Meeting SDK)" whose first step is clarifying the integration. Three things need answers before a CPU or performance problem is diagnosed. One is whether the integration uses Client View or Component View. Another is how many participants are expected and whether gallery view is required. The last is which devices are targeted, such as low-end laptops, thin clients or mobile browsers.